Reviewing a draft, a quality manager notices that it mentions the warehouse and the shop floor but says nothing about parts on trucks or at the buyer's site. She cannot tell whether those places are clear or were forgotten.

That ambiguity is why the `ncr-writeup` skill in Anthropic's Claude for Manufacturing plugin addresses five locations in every nonconformance report (NCR), including those with a zero quantity. An omitted location reads as "no parts there" rather than "nobody has checked." The five are ordered by urgency, which is roughly the reverse of how easy they are to reach:

1. `installed_at_customer`
2. `at_customer`
3. `in_transit`
4. `wip_at_machine`
5. `finished_goods`

A draft that follows the skill would show her an entry for each one.